**My script sends `anthropic-beta: ce-plugins-2026-09-01` when listing Plugin installation settings, because I believed the call fails without it. Is it mandatory?**

It is optional. The List Plugin Installation Settings endpoint of the Plugins API (Claude Enterprise organizations only, not those with HIPAA readiness enabled) accepts the `anthropic-beta: ce-plugins-2026-09-01` header but does not require it, so your current script can keep sending it. If you drop the beta header, the request must carry the `anthropic-version` header. This curl request omits the beta header and sends the version:

```bash
curl https://api.anthropic.com/v1/organizations/plugins/$PLUGIN_ID/installation_settings \
    -H 'anthropic-version: 2026-10-21' \
    -H "Authorization: Bearer $ANTHROPIC_API_KEY"
```